Marcus, who runs a documentation team, rereads every release note that the team's AI agent drafts because he can never be sure what it counted as finished. Claude Academy's answer for human-agent teams is to build checks that agents can use. For every task the team asks an agent to do, it gives the agent a rubric describing what "passing" looks like. Marcus might write one for release notes: each change has a plain-language summary, each summary names the affected feature, and the draft fits on one page. He would write a separate rubric for each other task he hands over. According to Claude Academy, this practice is the one that scales trust between humans and agents the most quickly.